**Q: Does every new install of the MCP tunnel stack need its own tunnel in claude.ai? I assumed one tunnel per deployment on Claude Enterprise.**

An existing tunnel can have another install. In that case the Owner opens the existing tunnel's page in place of the **Create tunnel** step, then creates a new connect token and names it for this install. The engineer uses the same tunnel ID and domain.

Check first whether you need a full install at all. If the goal is just one more host beside a Docker Compose install that is already running, follow the "Add a host" procedure instead of the full setup. That procedure copies the first host's files.